Net of fees is the required basis for performance figures in a client report, and the exception applies only when the client or compliance requires gross. Appropriate disclaimers and disclosures, such as those on past performance and risk factors, are always to be included. Both rules appear among the important notes of client-report, a skill in Anthropic's anthropics/financial-services repository.